**Q: My Claude Code mod shows a nice graphic in the Desktop app, but terminal users just get a blank pane. How do I give them something?**

If the pane returns only an `Svg`, that explains it. `Svg` draws in the Desktop app and the VS Code extension, and in the terminal such a pane opens empty. The fix is to check `e.surface` in your `ui.render` handler, where `e` is the event the handler receives, and return a different element tree for the terminal. That alternative tree can use elements the terminal does draw: `Text` for a written summary, for example, or `Raster`, a grid of colored character cells that suits a heat map or a sparkline. Keep returning the `Svg` for the Desktop app and the VS Code extension.